After a long chat with Claude about how to reorganize volunteer shifts, the coordinator of a food bank has three decisions, a few useful observations and no written record that her team can read. Copying a raw transcript into the team wiki would bury the points that matter.

The notion-knowledge-capture skill is built for this step. It is one of the skills included in Notion Memory, a plugin in the Claude marketplace. According to the plugin's listing, the skill transforms conversations and discussions into structured documentation pages in Notion. It captures the insights, decisions and knowledge found in the chat context, formats them appropriately and saves them to places such as wikis. For the coordinator, the shift discussion is the chat context, and the result is a structured Notion page. She gets the skill by adding the Notion Memory plugin to Claude.